An effort-only system message on the Claude API has `role: "system"`, `content: []` and `output_config: {effort: ...}`, and needs the beta `mid-conversation-output-config-2026-07-01` on a model supporting per-message effort, such as Claude Opus 5.6. Alone, it is accepted anywhere in `messages`, exempt from the placement rules for mid-conversation system messages. Still, add it after everything already sent and keep it there. Beside a system message with content, both obey the rules: follow a user message (or an assistant message ending in server-tool use), be last or precede an `assistant` turn, and never be `messages[0]`.